**Getting the marketplace or skills-directory copy to load again in Claude Code**

If your installed marketplace plugin, or your plugin under `~/.claude/skills/` or `.claude/skills/`, is being replaced by a `--plugin-dir` copy with the same manifest name, turn that copy off. Only an enabled session-only plugin shadows others, so with it disabled your own copy is the one Claude Code loads. For a plugin named `hello-plugin`, the settings entry that disables the session-only copy is `"enabledPlugins": {"hello-plugin@inline": false}`.